Do the instructions describe a set of tools, or one place in Slack? The answer picks the Claude Tag feature. Guidance for a single channel or workspace goes in Claude Tag settings. Guidance that travels with a set of tools goes in a Bundle, a named set of access that can carry instructions. The same feature gives Claude matching access in several channels or throughout a workspace. Bundles can be changed through the beta Claude Tag API, which only Claude Enterprise organizations can use.